**Q: We deployed `strictKnownMarketplaces` to laptops through MDM, so Cowork users can't add unapproved plugin marketplaces either, correct?**

Not correct. A `managed-settings.json` file or MDM policy deployed to computers applies only to Claude Code on those computers. An Owner or Primary Owner needs to set `strictKnownMarketplaces` (the allow list) and `blockedMarketplaces` (the block list) in Organization settings. Once they're set there, Claude checks them whenever someone in your organization adds a marketplace from a Git repository in Claude, Claude Desktop or Cowork. The check covers marketplaces that users add for themselves in Customize and ones added organization-wide in Organization settings > Plugins & skills. Any repository the lists don't permit is refused, with Anthropic-built marketplaces as the exception.